One public key sits hard-coded in a script at a sports-statistics company, where it checks Anthropic's signatures on the access-event history. The engineer who inherited the script worries about the day Anthropic switches keys.

Claude Platform serves these keys in-band. The Access Transparency transparency log (beta, read through the Compliance API) has a verifier keys endpoint that returns the public keys that sign checkpoints, the short signed statements committing to the log's contents. During a planned key rotation, the new key joins that list before it starts signing, and the earlier keys remain listed. Checkpoints the company saved earlier therefore continue to verify.

The engineer should replace the single constant with the list from that endpoint and handle multiple keys. A signature by a key that appears in Anthropic's published key fingerprints is what proves a checkpoint came from Anthropic's log.